**Architecture review: comments on a proposal to "tunnel everything"**

The proposal under review reads: "We run two Model Context Protocol (MCP) servers. The ticketing server is already on the public internet, and the inventory server is private. We will build one MCP tunnel, put both servers behind it, and use it from our Messages API app and from claude.ai." An MCP tunnel is the feature that gives Claude a path to an MCP server in a private network.

**Comment 1: take the ticketing server out of the tunnel.** A server that the internet can already reach should be connected directly. For the app, use the Messages API MCP connector. An agent built on Claude Managed Agents would use the Claude Managed Agents MCP connector, and people working in claude.ai would add a custom connector.

**Comment 2: one tunnel will not cover both products.** Tunnels are set up per product, according to where the server will be used. The Messages API app belongs to Claude Platform, and organization members in claude.ai belong to Claude Enterprise. Using the inventory server in both places means getting access twice and setting up two tunnels, one for each product.

**Comment 3: the plan omits the preview status.** On Claude Platform, MCP tunnels serve apps and agents built with the Messages API or Managed Agents, and they are in research preview. Add a step to request access to that preview before the app work is scheduled. In Claude Enterprise, MCP tunnels are available.

**Requested changes:** a direct connection for ticketing, and two tunnels for inventory.